Your Anthropic organization's name and the user profile's ID become visible to an end customer once they log in through an enrollment link you created. They also see your platform named, along with their own organization and the invitation's expiry. From there they can accept with **Link profile**, or enter the Verification Portal without linking by choosing **Skip for now**. The card that offers this decision is titled **Link your partner profile**.